`retry-after` is a response header to check on a Claude API 429 (`rate_limit_error`). Its value is the number of seconds to wait before retrying the request. The header is not present on every 429: a response caused by reaching the usage tier's monthly spend cap omits it, and retries in that case fail until access resumes.